An operations manager oversees several kinds of agents whose network needs change over time. One fixed rule is too rigid, but he wants a person to set the outer limit and a way to see what was decided.

The `openshell-policy/` demo for Claude Managed Agents addresses this. It is in `managed-agents/self-hosted-sandboxes` of Anthropic's `claude-quickstarts` repository and builds, through a policy hook, on the `openshell/` demo, which runs each session in an NVIDIA OpenShell sandbox.

Each kind of agent gets a ceiling that a person signs. The agent starts with the least access, then grows, promotes and shrinks its network rules, and OpenShell's prover decides every change. The demo also adds three things for oversight: a kill switch, a ledger of every policy decision, and a record of the connections OpenShell allowed and denied.